**Mixed audio versus per-user audio**

Raw audio from other participants is available in two forms in the Zoom Video SDK for Linux. An app that wants the mixed audio implements `onMixedAudioRawDataReceived()`, and one that wants audio per user implements `onOneWayAudioRawDataReceived()`. Neither form comes through a user pipe, the per-user object that carries raw video or share data. Both depend on a subscription made through the audio helper.

```cpp
sdk->getAudioHelper()->subscribe();
```